# Design note: one directory per agent

**Context.** Our Claude Managed Agents resources live in files synced by `ant apply`, a command in Anthropic's `ant` CLI (2.18.0 or later). We could group files by kind (`agents/`, `environments/`, `vaults/`) or by agent. `ant apply` supports both, and we chose grouping by agent.

**Layout.**

```
agents/summarizer/agent.md
agents/summarizer/environment.yaml
agents/summarizer/vault.yaml
agents/summarizer/deployment-nightly.yaml
```

**Naming.** Files called only by their kind, like `agent.md` and `environment.yaml`, take the directory's name, here `summarizer`. Longer names must begin with the kind to be recognized by filename: `environment_staging.yaml` works and `staging-environment.yaml` does not. No filename makes a vault, so `vault.yaml`, which sits outside `vaults/`, declares its type:

```yaml
# agents/summarizer/vault.yaml
type: vault
display_name: Summarizer
```

**References.** Managed resources point to each other by path, resolved relative to the file that contains the reference. The relevant lines of the deployment are:

```yaml
# agents/summarizer/deployment-nightly.yaml
agent: ./agent.md
environment_id: ./environment.yaml
vault_ids: [vlt_...]
```

Skills work the same way: an agent stored directly in `agents/` would list `skills: [../skills/pr-summary]`, adjusting the path if it sits deeper. `ant apply` follows these references, applies the targets in dependency order and substitutes their IDs.

**Bootstrapping order.** `vault_ids` accepts no paths, even for a vault file in the same directory. A new agent directory therefore takes two passes: apply `vault.yaml`, copy the `vlt_...` ID out of `claude-lock.json` (the file where `ant apply` records IDs), then apply the deployment.

**Making changes.** We edit the file and rerun `ant apply`. An edited `agent.md` produces a new version of the agent, and the deployment that references it is updated in that same run.